A school-bus routing service gives its agent a function that texts drivers about route changes. The C# handler fires that function for every request it sees, whether or not the request was cleared.

The function is a custom tool in Claude Managed Agents (beta): the client runs it, and each call arrives as a `BetaManagedAgentsAgentCustomToolUseEvent`. The evaluated permission decides what to do. Run at once only on `"allow"`. On `"ask"`, get approval. On `"deny"`, do nothing, because the server answers a denied call. Any other value means don't run it, and throw:

```csharp
string? permission = e.EvaluatedPermission?.Raw();
if (e.Value is BetaManagedAgentsAgentCustomToolUseEvent call)
{
    if (permission == "allow") await Run(call);
    else if (permission == "ask") await AskAndConfirm(call);
    else if (permission != "deny")
        throw new InvalidOperationException($"Not running {call.ID}: its permission is '{permission}'");
}
```

`e` is a stream event; `Run` and `AskAndConfirm` are the service's own helpers.